A chief information officer at a mid-sized manufacturer wants to know whether any vendor building on Anthropic's models tackles company-wide system overhauls, as opposed to single tasks like drafting emails. She browses the agents and products area of the Claude Marketplace and finds Tessera AI, filed under "AI Enterprise Transformation" and marked as powered by Claude. The listing describes Tessera AI as one AI platform that maps a company's entire digital estate, meaning the whole set of business systems it runs, in order to de-risk end-to-end enterprise transformation. That matches her scope: she is not replacing one application but reworking many connected ones. The claim about reduced risk is Tessera's own description of its product, so she treats it as something to test in her vendor evaluation.